Four states of the practice profile, the plugin's CLAUDE.md config file, determine how setup proceeds in Anthropic's commercial-legal plugin. A fully populated profile counts as configured and is skipped, except with `--redo` or `--side <sales|purchasing>`. Leftover `[PLACEHOLDER]` or `[Your Company Name]` markers without a pause comment mean the template was never completed, prompting an offer to restart or continue from the first placeholders. A `<!-- SETUP PAUSED AT: -->` comment leads to an offer to resume at that section, and a missing file starts the interview. This logic belongs to the cold-start-interview skill in anthropics/claude-for-legal.